While drawing a data-flow map, Efua Smith needs to mark where the data kept by Anthropic's safety systems for a Claude Platform Workspace ends up. The answer is in `inference_data_privacy.safeguards_storage` of the `BetaWorkspace` object, returned by the beta Create Workspace endpoint (`POST /v1/organizations/workspaces`) when the `anthropic-beta` header includes `efs-2026-10-01`. The field covers the data that Anthropic's safeguards systems retain for the Workspace. With `type` set to `external`, that data goes to the organization's External Storage named by `external_storage_id`. With `internal`, no External Storage is used, and the data goes to Anthropic's storage or, on a cloud provider's platform, to that provider's storage. A third type, `none`, means the organization's zero data retention applies. Efua should allow for lag, because a recent change may not have taken effect yet.